**Q: I'm new to this. I figured the Automations.app social media plugin only writes posts and leaves the planning and results to me. Is that all it does?**

No, its listing describes more than writing. According to the Claude marketplace, Social Media & Scheduling - Automations.app does three further things. First, it builds a social scheduling calendar for planning posts. Second, it exports a CSV (a comma-separated values file) that the listing calls "review-ready." Third, it tracks results in three measures: clicks, signups, and sales. Along with drafting captions, threads, scripts and carousels, the plugin is therefore presented as handling the calendar, the export for review, and the tracking.